**A freelancer sent us a landing page and I can't tell whether it really sounds like us. Can Claude check existing copy, or does it only write new stuff?**

Claude can check it. The Marketing plugin includes a skill called /brand-review, which reviews content against three things: your brand voice, your style guide and your messaging pillars. That makes it the skill to use for the freelancer's page.

Its counterpart in the same plugin is /draft-content, which writes new material such as blog posts, email newsletters and landing pages. Use /draft-content to produce copy and /brand-review to assess it. Where an admin manages plugins, the Marketing plugin might not be available to you yet.